# Design note: which stop mechanisms reach a running `post-session` hook

Claude Code self-hosted runners, in public beta on Team and Enterprise plans, start the Claude session child and the `post-session` lifecycle hook in separate POSIX process groups, neither of which is the runner's. That isolation blocks one class of signal and leaves the others effective.

| Mechanism | Reaches a mid-run `post-session` hook? |
|---|---|
| Group-wide signal (`kill -- -<pid>`, shell job control, a group-wide watchdog) | No |
| Cgroup-wide kill | Yes |
| Forced runner exit in the container recipes or under default systemd | Yes, treat it as fatal |
| The hook's own timeout | Yes, the whole hook group |

**Group-wide signals** land on the runner and on a subprocess that is partway through a `checkout` hook, since that one is deliberately left in the runner's group. The session child is spared along with the `post-session` hook.

**Cgroup-wide kills** ignore process groups. Examples are systemd's default `KillMode=control-group` and the `SIGKILL` that Kubernetes delivers to the whole container once `terminationGracePeriodSeconds` expires. They reach everything, so the grace period has to be long enough for the whole drain, the runner's graceful shutdown.

**A forced exit** ends the container in the Kubernetes and Docker Compose recipes, where the runner is PID 1. Under default systemd, the cgroup-wide kill takes the hook as well. In both setups the grace period is the protection to depend on.

**The timeout** is set by `--post-session-hook-timeout-sec`. On expiry the hook's process group receives `SIGTERM`, then `SIGKILL` after two seconds, which stops workers like rsync, git or tar from lingering as orphans. The exception is a worker that has pointed its output at a file and survives the `SIGTERM` stage: the runner supervises only until the hook's stdio closes, so it can no longer reach that process.